To read how Claude Haiku 5.5 was evaluated for safety and what deployment decisions were made about it, a developer turns to the model's system card, which Anthropic publishes. A different question is what instructions the model runs under in Anthropic's own products. For claude.ai and the Claude apps, that text is also public, as the Claude Haiku 5.5 system prompt.